After copying a search snippet for her Claude chatbot, a museum's web developer notices that her MongoDB Atlas setup uses her own names for things. She is unsure which values in the snippet must change.

Three fields of the `$vectorSearch` stage, the pipeline step that searches by embedding (a numeric representation of text), tie it to her setup. The Python tutorial on retrieval-augmented generation (RAG) with MongoDB, published in the Claude Cookbook in March 2024, sets them as follows:

```python
"index": "vector_index",
"queryVector": query_embedding,
"path": "embedding",
```

`index` should correspond to the name given to the vector search index when it was defined; the tutorial named its index `vector_index`. `queryVector` takes the embedding of the user's query. `path` is the document field that holds the embeddings. If she named her index or field differently, she puts her own names in `index` and `path`.